**Q: My coordinator agent wrote a Markdown file. What's a quick way to see its outline without dumping the whole thing?**

Take the content from the coordinator's `write` tool-use event and print only the lines that start with `#`, which are the Markdown headings. The Claude Cookbook sales-proposal example for Claude Managed Agents (beta) does this in Python, where `client` is `anthropic.Anthropic()` and `session` is the coordinator's session:

```python
BETAS = ["managed-agents-2026-04-01"]

proposal = ""
for ev in client.beta.sessions.events.list(session.id, limit=1000, betas=BETAS):
    if (
        ev.type == "agent.tool_use"
        and ev.name == "write"
        and ev.input["file_path"].endswith("proposal.md")
    ):
        proposal = ev.input["content"]
        break

for line in proposal.splitlines():
    if line.startswith("#"):
        print(line)
```

The first loop finds the first `write` call to `proposal.md` in the session's event log and stores its content in `proposal`. The second loop shows the section structure. Print `proposal` itself when you want the full document.